**Searching for an endpoint that starts a run**

No additional request is needed, or exists, to launch a background multiagent job in Claude Managed Agents. You describe the task in a `user.message`, and the agent settles both whether to start the job and at what moment. Instructions on when to do so can go in the message itself or in the agent's system prompt. The job is a workflow run, part of the beta dynamic workflows feature (type `multiagent_20261001`, not on Amazon Bedrock). Its start isn't gated by permission policies, which take effect on the tools that the run's agents call.